`aws:CalledViaLast` is one of two condition keys that can restrict `sts:GetWebIdentityToken` for Claude Platform on AWS. Tested with `StringEquals`, it requires that the platform's gateway makes the call. The other key, `sts:IdentityTokenAudience`, is tested with `ForAnyValue:StringEquals` against Anthropic's two audiences. The `AnthropicFullAccess`, `AnthropicLimitedAccess` and `AnthropicReadOnlyAccess` managed policies apply the same restriction.

```json
{
  "Effect": "Allow",
  "Action": "sts:GetWebIdentityToken",
  "Resource": "*",
  "Condition": {
    "ForAnyValue:StringEquals": {
      "sts:IdentityTokenAudience": [
        "https://api.anthropic.com",
        "https://platform.claude.com"
      ]
    },
    "StringEquals": {
      "aws:CalledViaLast": "aws-external-anthropic.amazonaws.com"
    }
  }
}
```